**Checking that saved design steps reproduce your result**

Two designs for the same launch give you something to compare: the one you refined by hand with Claude, and one produced from the saved process. To get the second, start a fresh chat in the brand project (the project containing your brand files and instructions) and name the launch you already designed. Then call the newly saved skill, Claude's written-down version of your steps, by typing a slash and its name, for example `/launch-design-process`. Do this comparison once.